**Different beta header per cloud for listing vaults?**

*We're moving our vault listing call from the Claude API to AWS, and possibly Google Cloud later. I figured each platform had its own beta flag and version string. Which values do I swap in?*

None need swapping. For the beta List Vaults endpoint (`GET /v1/vaults`), the example requests send the same pair of headers on the Claude API, Claude Platform on AWS and Google Cloud (Anthropic managed):

```bash
-H 'anthropic-version: 2026-10-21' \
-H 'anthropic-beta: managed-agents-2026-04-01'
```

The examples differ in URL and authentication. The Claude API one uses your API key as a bearer token, the AWS one is signed with SigV4 and adds an `anthropic-workspace-id` header, and the Google Cloud one uses a `gcloud` access token.